**Three lookups at checkout, hundreds at month end**

A freight broker's assistant calls tools in two patterns. For a single quote, it needs rates from three carriers. For the monthly review, it loops over hundreds of shipments, fetching each record. Done one call at a time, both patterns feel sluggish.

Claude Platform has two features for many tool calls. Parallel tool use means that Claude can call several tools in one response, so the three carrier lookups can be requested together.

Programmatic tool calling suits the long loop. It lets Claude call your tools from code in the code execution container, the environment where Claude's code runs. The alternative is one model round trip for each call, in which every result goes back to the model before the next call. With programmatic tool calling, the code steps through the shipments instead.